**Conversations that break after a deploy or restart**

A conversation with Claude Fable 5.2 may run cleanly until the service redeploys with a new prompt template. If the resumed session regenerates its system prompt or first message, the text can differ from what existing thinking blocks were signed against, and the Claude API's preserved thinking check fails. Restarts and resumes carry the same risk. A quieter version occurs when messages are reconstructed from database rows or ORM objects instead of the saved wire JSON, since that conversion may be lossy. On every preserved thinking model, both symptoms point to the application's persistence and resume path.